Needing an environment that the repository cannot test is the stated reason two features are missing from the Code Modernization plugin's live progress pane (early access). One is approving from a phone. The other would compare live traffic between the legacy and the modern system and fall back automatically, and the pane's README in anthropics/claude-plugins-official calls it the cut-over console. The README lists both as not built.